**Why does swiping up in my inline app scroll the chat?**

*Testing my MCP App in Claude on my phone. When I drag up or down on it, the whole conversation moves and my content ignores me. Weirdly, the carousel swipes sideways just fine. Did I break a touch handler?*

Your handlers aren't the cause, as this behavior is intended. On mobile touch devices, Claude's conversation view owns vertical scrolling. When an MCP App is rendered inline, meaning directly in the conversation, vertical pan gestures that start inside it go to the conversation scroll instead of to the app's content. The design keeps a tall widget from trapping the user.

Only vertical pans are redirected. Taps work normally, and so do horizontal gestures such as swiping a carousel or panning a map.